**`exclude_tools: ["memory"]` on tool-result clearing (Claude API)**

`"exclude_tools": ["memory"]` tells the `clear_tool_uses_20250919` edit to leave the memory tool's reads and writes alone when it clears old tool results. The memory tool lets an agent keep notes in persistent storage outside the context window. If the setting is missing, the agent could lose track of what it just saved.

```python
{
    "type": "clear_tool_uses_20250919",
    "trigger": {"type": "input_tokens", "value": 200_000},
    "keep": {"type": "tool_uses", "value": 6},
    "exclude_tools": ["memory"],
}
```

The trigger and keep numbers in this Python example are Claude Cookbook demo values, used with the betas `context-management-2025-06-27` and `compact-2026-01-12`.